# How to verify an LLM gateway from Bash or Zsh before using Claude Code

An LLM gateway is your organization's proxy between Claude Code and the model provider. Testing it directly with a one-token request, before you open Claude Code, means that a failure points at the gateway rather than at your Claude Code configuration.

**1. Export the variables.** The test reads them from the shell, so export them even if the same values already sit in a settings file.

```bash
export ANTHROPIC_BASE_URL=https://llm-gateway.example.com
export ANTHROPIC_AUTH_TOKEN=sk-gateway-key
```

**2. Send the request.**

```bash
curl -sS -w '\n%{http_code}\n' -X POST "$ANTHROPIC_BASE_URL/v1/messages" \
  -H "Authorization: Bearer $ANTHROPIC_AUTH_TOKEN" \
  -H "anthropic-version: 2023-06-01" \
  -H "content-type: application/json" \
  -d '{"model": "claude-sonnet-4-6", "max_tokens": 1, "messages": [{"role": "user", "content": "."}]}'
```

For a gateway that expects keys in the `x-api-key` header, swap the `Authorization` header for `x-api-key: $ANTHROPIC_API_KEY`.

**3. Read the result.** A `content` field in the response shows that the gateway is reachable and accepts the credential. An unknown-model error is also a pass for the URL and credential, because authentication happened before the model name was refused. A `401` means the credential was rejected; if you guessed between `ANTHROPIC_AUTH_TOKEN` and `ANTHROPIC_API_KEY`, switch to the other variable and export again.

**4. Confirm inside Claude Code.** Launch `claude` from the same shell so that it inherits the exports, send a message, then run `/status`. The **Status** tab should list your gateway address on the `Anthropic base URL` line; without that line, the variable never reached the session. An `Auth token` or `API key` line naming your variable shows that the gateway credential, not a saved claude.ai login, is active.